The protocol version appears twice in a Model Context Protocol (MCP) request over Streamable HTTP (revision 2026-07-28), and the two copies have to be equal. One is an HTTP header:

```http
MCP-Protocol-Version: 2026-07-28
```

The other is a field of the `_meta` object in the request body:

```json
"io.modelcontextprotocol/protocolVersion": "2026-07-28"
```

A server that sees different values in these places is required to reject the request. It responds with HTTP status `400 Bad Request` and the JSON-RPC error called `HeaderMismatch`.